**I denylisted an MCP server's command, but people still run it**

Our `deniedMcpServers` list in Claude Code has a `serverCommand` entry for a server we don't want. Someone got it loading anyway. What did I miss?

A denylist `serverCommand` entry blocks only the precise command it spells out. Start the same server with a different command and Claude Code loads it. To limit what can run, use the allowlist: list each permitted local server by command and each permitted remote server by URL in `allowedMcpServers`, then set `allowManagedMcpServersOnly` in managed settings so users can't broaden the list from their own settings files.

```json
{
  "allowedMcpServers": [
    { "serverCommand": ["node", "server.js"] },
    { "serverUrl": "https://mcp.example.com/*" }
  ],
  "allowManagedMcpServersOnly": true
}
```

Some servers, such as those your organization provides through `managedMcpServers`, skip the allowlist check.